**"Instance cannot be destroyed." during a bucket reapply**

"Instance cannot be destroyed." is a message you can see when running the Terraform file that builds a Google Cloud customer-owned storage bucket for Enterprise Frontier Safeguards (beta). It shares a fix with a second message, "organization_id differs from the value that Terraform's state keeps": pass the values that your first apply used. An exception applies if that first apply had the wrong `organization_id`. In that case make no changes, and contact your Anthropic account team.